**Dead air during a live trivia stream**

On a streamed quiz show, an AI co-host built on the Claude API comments on each answer. Viewers notice an awkward silence before it speaks, and the developer first blames the studio Wi-Fi.

That pause is latency: the delay between submitting a prompt and receiving the generated output. Lower latency means faster responses, which is crucial for real-time applications, chatbots and interactive experiences such as this show.

The network is only one suspect. Latency can be affected by model size, hardware capabilities, network conditions, and the complexity of both the prompt and the generated response. The developer should therefore check more than the connection, including the size of the chosen model, how elaborate the prompt has become and how involved a reply the co-host is asked to produce.